T-Mix, the T-Mobile offering that lets customers personalize wireless plans and choose benefits, was built with Claude's help on both the product side and the engineering side. Claude helped product and design teams review requirements and shape the experience. It helped engineers write, change, test, and refine the code. Anthropic's December 17, 2026 article said these capabilities, combined with T-Mobile's modernized technology and engineering expertise, helped make the launch possible in months.